**Can I format the text above my MCP form with Markdown headings and bullet lists? I have about 6,000 characters of instructions to show in Claude chat.**

Neither the formatting nor the length fits. That text is the `message` of an elicitation request, the form or link that a remote Model Context Protocol (MCP) server sends to ask the person for input during a tool call. On specification version 2026-07-28, a Claude chat conversation shows `message` as one paragraph of plain text, so write it as ordinary sentences without relying on headings or lists.

Keep it to 4,000 characters. Claude can cut whatever comes after that point, which would put roughly the last third of your instructions at risk.